**Q: I've run small-molecule programs for years but this is my first biologic. Does Anthropic's clinical-trial-protocol skill expect a totally different clinical package?**

Not totally different. The skill, found in the anthropics/healthcare repository, describes the clinical data for a BLA (Biologics License Application) as similar to that for an NDA (New Drug Application). It then flags four points for biologics. Potency assays are critical. Immunogenicity is monitored throughout development. Manufacturing consistency has to be demonstrated. Post-market safety studies, which it labels REMS, may also be required, so that last item is a possibility and not a certainty. These are the skill's own summary points, and its README says they are not regulatory advice.